You do not have to write the prompt or the code from scratch if you want Claude to review the events of your Claude Managed Agents (beta) sessions after the fact. Working code, the steps to set it up, and a prompt for the review are already published together. They make up the security review recipe in the Claude Cookbook, found at this address:

```text
platform.claude.com/cookbook/managed-agents-cma-agent-security-review
```